Copying a credential into a container build or an environment file may look convenient while you set up a worker, but it is a security mistake for self-hosted sandboxes in Claude Managed Agents (beta). The credential that authorizes queue polling and result submission belongs in a secrets manager. If there is any suspicion that someone else has seen it, the developer rotates it right away. These rules apply to the environment service key, `ANTHROPIC_ENVIRONMENT_KEY`.